A DevOps engineer deploys a local database tool to Claude Desktop as a managed stdio MCP server, one set up by administrators in `managedMcpServers`. The tool reads a token from an environment variable, and the token changes often, so he has been editing the configuration by hand whenever it changes.

Claude Desktop v1.21459.0 (2026-07-14) added two subfields that fit. `managedMcpServers[].envHelper` is a string naming a helper executable that prints environment variables as JSON for a managed stdio server. `managedMcpServers[].envHelperTtlSec` is an integer: the maximum age in seconds of a cached `envHelper` result, 300 by default.

He writes a script that prints the current variables as JSON and adds these fields to the server's entry, shortening the cache to two minutes:

```json
"envHelper": "/usr/local/bin/db-env",
"envHelperTtlSec": 120
```